**A subagent result marked as partial in Claude Code**

When a subagent's output is labeled partial and comes with a suggestion to continue it via `SendMessage`, the subagent ran out of turns and did not complete its work. Claude Code introduced this labeling in release 2.1.246 (August 25, 2026) so that such a result would no longer look like a finished one. The limit that caused the stop is the subagent's `maxTurns` value.